**Q: Our Managed Agents sandbox code has to use another organization's Claude credentials, and we can't move that call. Is there an allowlist that makes all the `limited` sandbox restrictions go away?**

There is a list, but it lifts only some restrictions. Claude Managed Agents (beta) lets you add the other organization to your trusted organizations. After that, its API keys and access tokens behave in your sandboxes like those of the organization running the session.

Two kinds of call have to leave the sandbox regardless. One is any call that fails with a key from any organization. The other is a call that triggers a Claude Code routine in another organization, trusted or not, because a trusted organization's routine token is still treated as another organization's key.